**How do I swap the model and drop the system prompt for a single Managed Agents session?**

Use an `agent_with_overrides` object as the `agent` value in `POST /v1/sessions` (beta Claude API). Setting `system` to null clears the agent's system prompt. A string replaces it, up to 400,000 bytes of UTF-8 text, and omitting `system` preserves it. Note that null and omission do opposite things here. For `model`, send a model string such as `claude-opus-5-5` or a `model_config` object; if you omit it, the agent's model is used. The saved agent itself is not modified.

```json
{
  "agent": {
    "type": "agent_with_overrides",
    "id": "YOUR_AGENT_ID",
    "model": "claude-opus-5-5",
    "system": null
  },
  "environment_id": "YOUR_ENVIRONMENT_ID"
}
```